Why build two new homes for traffic when one already exists? The engineer behind a wedding-venue proposal writer wants to keep venues that qualify for zero data retention (ZDR) where requests land today and create a new place only for the others.

That existing place is the Default Workspace, and it shouldn't hold either group of end customers, eligible or not. On the Claude API, every user whose organization role allows API access can use it. An organization admin creates one dedicated workspace per group instead.

Fresh workspaces inherit nothing from the others. Before the first proposal goes through, the engineer checks each one's spend and rate limits and, if the company uses US-only inference, its data residency settings. The same guidance applies on Claude Platform on AWS and Claude Models on Google Cloud (Anthropic managed).